**OAuth consent screen for a Claude connector**

The consent screen of a remote MCP server's OAuth flow must show the hostname of the redirect URI clearly. That is a requirement of the MCP authorization spec. The spec further recommends adding a warning when a client's registered redirect URIs are all loopback addresses, the kind of redirect Claude Code uses. The risk behind the warning is that any process on the local machine can bind a port and present itself as the client.